**Q: I'm new to Anthropic's Go SDK. Which call sends a message to Claude, and what comes back?**

Use `client.Messages.New`. In the Anthropic Go SDK (anthropic-sdk-go), this method creates a message by sending POST /v1/messages. It takes two arguments: a `context.Context`, and an `anthropic.MessageNewParams` value that holds the request. It returns two values, a pointer to an `anthropic.Message` and an `error`.

The full signature is:

```go
client.Messages.New(ctx context.Context, params anthropic.MessageNewParams) (*anthropic.Message, error)
```

A call captures both return values and checks the error before touching the message:

```go
// params is an anthropic.MessageNewParams
message, err := client.Messages.New(ctx, params)
if err != nil {
	return err
}
// message is an *anthropic.Message
```